**Questions and answers: tuning `WorkPoller` in TypeScript**

Claude Managed Agents is in beta (header `managed-agents-2026-04-01`) on the Claude API and Claude Platform on AWS. A `self_hosted` environment has a queue of work items. In the TypeScript SDK, `new WorkPoller()` polls that queue and hands each claimed session to your loop.

*Can the poller quit when there is nothing left to do?*
Yes. The `drain` option decides what happens at an empty queue: polling either stops there or continues while the poller waits for new work.

*How long does one poll last?*
`blockMs` is the time, in milliseconds, that a single poll waits for work to arrive before it returns. The default is a 999ms long-poll.

*Can I set `blockMs` to five seconds?*
No. A number must fall between 1 and 999. You don't need a larger value to keep waiting, because the helper issues the next poll automatically.

*How do I check the queue without waiting at all?*
Pass `null` as `blockMs`, which makes the check non-blocking. Zero is outside the permitted range.

*What about items that were claimed and then never acknowledged?*
Give `reclaimOlderThanMs` a number of milliseconds. Work items that were claimed but went unacknowledged within that time are reclaimed.

*Does the poller do anything after my loop body finishes with an item?*
By default it posts a stop signal for that item, because `autoStop` is `true`. Change it to `false` in two situations: when the loop calls `handleItem()` on an `EnvironmentWorker`, and when the loop launches a sandbox for the item and moves on.